# Decision guide: reading MCP error codes -32022, -32602 and -32021

Three error codes come up when a Model Context Protocol (MCP) client and server fail to connect under protocol version `2026-07-28`. Each one points to a different next step.

| Code | Name | What to inspect |
|---|---|---|
| `-32022` | `UnsupportedProtocolVersionError` | The error's `data` field |
| `-32602` | Invalid params | The request's `_meta` fields and other inputs |
| `-32021` | `MissingRequiredClientCapabilityError` | The request's `clientCapabilities` |

**If the code is `-32022`,** the problem is protocol compatibility. The `data` field of the error lists the versions that the server supports. A call to `server/discover` also reveals which protocol versions the server supports.

**If the code is `-32602`,** a required per-request `_meta` field may be absent. Two fields are mandatory on every request: `io.modelcontextprotocol/protocolVersion` and `io.modelcontextprotocol/clientCapabilities`. Leaving out either one gets the request rejected with this code. A third field, `io.modelcontextprotocol/clientInfo`, is one that clients should include, but it is not among the two required fields. The code is not proof of a `_meta` problem, since many other malformed inputs produce `-32602` too.

**If the code is `-32021`,** the server needs a capability that the request's `clientCapabilities` did not declare. Elicitation is one example of such a capability. The error names whichever capabilities are missing.

For the `_meta` and capability cases, inspect the request's `_meta` next to the `server/discover` response and confirm that client and server each declared what was expected.